Collecting every recently changed Safety Case in Python takes no manual paging. Iterating over the list result requests further pages as needed, and `limit` only controls how large each page is. The method, in Anthropic's beta Safety Cases API (Compliance API), is `client.beta.compliance.review.cases.list`:

```python
import os
import anthropic

client = anthropic.Anthropic(api_key=os.environ["ANTHROPIC_ADMIN_KEY"])

latest = {}
for case in client.beta.compliance.review.cases.list(
    updated_at_gte="2026-11-23T18:15:34Z",
    order_by="updated_at",
    order="asc",
    limit=100,
):
    latest[case.id] = case
```

The keyword `updated_at_gte` corresponds to the `updated_at[gte]` parameter. This example uses Claude API credentials, with a Console Admin API key in `ANTHROPIC_ADMIN_KEY`.